**Q: I support two organizations that run Claude Desktop with their own model provider, the project coordinator, and the GitHub connector. One is set up for HIPAA and the other turned off the Code tab. How does pull request following work in each?**

In the organization set up for HIPAA, Cowork project threads follow the pull requests they opened only once the user has turned on **Auto-fix pull requests** (in **Settings**, under **Claude Code**), or when the user asks. Following means that Claude continues the thread's work after a review comment, a failed check, a merge, or a close.

Where the Code tab is turned off, the **Auto-fix pull requests** switch doesn't exist. A user there can ask Claude in the thread to stop following.